**We just signed up for Claude Enterprise. Is it a flat fee per person, or do we pay for what people actually use?**

It's usually both. A typical Claude Enterprise agreement has two components: a platform fee charged for each member, and consumption that is pooled across the organization and measured in tokens, the small chunks of text Claude counts as it reads a prompt and writes a reply. Your bill therefore moves with how much Claude gets used as well as with how many people have access. That describes the typical arrangement, and your terms may differ, so treat your company's own contract as the final word on how you are billed.